**Claude Desktop was working fine with our Bedrock setup, and today it's showing "Sign in again". Did I break something, and do I need to open a terminal?**

You don't need a terminal. If your organization uses in-app AWS sign-in with Claude Desktop on 3P and Amazon Bedrock, the app keeps an IAM Identity Center token from your last sign-in. The **Sign in again** prompt appears when that stored token has expired or has been revoked. Click the prompt, and the app reopens the AWS access portal in your browser so you can sign in. Expiry is routine: the IAM Identity Center access portal session defaults to 8 hours, and an administrator can configure it for up to 90 days.